**`connectors`, `plugins`, `skills` and `artifacts` analytics (Anthropic Python SDK, beta)**

The `connectors`, `plugins`, `skills` and `artifacts` resources of `client.beta.organization.analytics` each provide a beta `list(**params)` method in the Anthropic Python SDK. They call GET /v1/organizations/analytics/connectors, /v1/organizations/analytics/plugins, /v1/organizations/analytics/skills and /v1/organizations/analytics/artifacts. In the same order, they return a `SyncPageCursor` of `BetaAnalyticsConnectorActivity`, `BetaAnalyticsPluginActivity`, `BetaAnalyticsSkillActivity` and `BetaAnalyticsArtifactActivity`.

```python
client.beta.organization.analytics.connectors.list(**params)
client.beta.organization.analytics.plugins.list(**params)
client.beta.organization.analytics.skills.list(**params)
client.beta.organization.analytics.artifacts.list(**params)
```